During live online auctions, a widget rewrites each bid update as a one-line caption with Claude Haiku 5.5. The developer wants no reasoning step for these captions. A second feature that estimates an antique's value should keep reasoning and let staff read it, yet the logs show none.

Thinking, the model's reasoning before its reply, is on by default on Claude Haiku 5.5, so the caption requests have to turn it off explicitly:

```
thinking: {type: "disabled"}
```

This setting is accepted only when `effort` is `high` or below. The default effort, `medium`, qualifies; a level above `high`, such as `max`, does not.

The empty logs have a separate cause. Claude Haiku 5.5 omits thinking text by default, even when thinking is on. The valuation requests should set `display: "summarized"`, which returns summaries of the thinking.